Claude for Outlook, one of the Claude for M365 add-ins, reaches the Microsoft Graph mailbox and calendar API at `graph.microsoft.com`, so any organization using Outlook allowlists that domain. An organization on Claude accounts and the Anthropic API (1P) needs Microsoft Entra ID sign-in via Nested App Auth only to get the Graph token for Outlook. An organization on a third-party platform (3P) needs that sign-in at all times, with or without Outlook, for reading admin config and issuing tokens. In both cases the domain is `login.microsoftonline.com`.